**Someone told me a Fable reset lifts the 50% cap so I can put my whole weekly Claude limit toward Fable 5.2. True?**

That's wrong. A Fable limit reset, part of the Claude Fable 5.2 launch offers for eligible paid plans, leaves every usage limit at its existing size, including the cap that holds Fable models to 50% of your weekly usage limits. What it does is hand back usage you've already spent: the Fable usage on your weekly limit, plus the whole five-hour window if your account has a five-hour limit. You end up able to use Claude more before your limits next reset, but always inside the same limits as before.